**I do variance commentary every single close, and I'd rather not re-explain my setup to Claude Cowork each month. Is there a way to make it stick?**

Yes, create a Cowork project from your working folder, meaning the folder on your machine that holds the actuals, prior period, budget and chart of accounts. A project in Claude Cowork keeps instructions, memory and scheduled runs attached to that folder, so they're there when the next close comes around. Simply pointing Cowork at the folder is enough to get a draft written. The project is the step to add when the task recurs every close, as variance commentary does.